Three things must be in place before building the sample app: Node.js 18+, an account with ngrok, and a Zoom Marketplace app whose type is "Zoom App". A paid ngrok plan is not needed, since the free tier is stated to work. These requirements open the "Quick Start - Hello World Zoom App" example in the `zoom-apps-sdk` skill of the Zoom plugin, found in the anthropics/knowledge-work-plugins repository.